A paralegal at a small firm spends her afternoons reading several long documents and boiling them down into one short brief. She wonders whether anyone has published a worked example of having Claude condense and combine material like this, so that she and the firm's developer have a place to start.

Anthropic's GitHub repository anthropics/claude-cookbooks has a guide on this topic, titled "Summarization with Claude". It lives in the `capabilities/summarization` directory. The guide explores Claude's ability to summarize and synthesize information from multiple sources, and it does so using various techniques. That matches her problem, since she needs to pull together several documents and not just shorten one. The guide belongs to the repository's Capabilities section, a collection of guides that each look in depth at one capability. To begin, she can open `capabilities/summarization` in anthropics/claude-cookbooks and read the main tutorial notebook, `guide.ipynb`.